# How to start using AI in a humanitarian organization, according to Prosper Global

Anthropic asked Nayid Orozco what another humanitarian organization should do if it wants to use AI responsibly but is unsure where to begin. Orozco is AI Solutions and Delivery Manager at Prosper Global, a global humanitarian organization, and runs its Claude deployment from the Technology for Development group. That job includes administering the Enterprise workspace, writing the guidelines on which data may be used, and connecting the teams using Claude with legal and data protection colleagues. The steps below are Orozco's advice.

1. **Start small and bounded.** Keep the first uses limited in scope.

2. **Put data protection first.** Orozco's wording is to put it "first rather than last."

3. **Assess each use case before scaling it.** Carry out a privacy impact assessment for every real use case. Orozco's reason is that "the risk lives in the use case, not in the tool."

4. **Choose tasks where value appears fastest.** According to Orozco, these are tasks that are high in volume or that carry a high cognitive load.

5. **Keep a human in the loop.** This applies to anything that affects a person's safety or dignity.

6. **Invest early in training and shared prompts.** Orozco said that what separates the people who love the tool from the people who bounce off it is almost always whether someone showed them how to use it well.

Steps 1 to 3 govern how far and how fast a use grows. Steps 4 and 5 govern which work is chosen and where a person stays involved, and step 6 deals with whether staff adopt the tool.